**Q: With a few async Claude streams open, every other async call in our Java service slows to a crawl. We gave `streamHandlerExecutor` and `completionExecutor` the same small fixed pool. Related?**

That setup can produce exactly this symptom. In the Anthropic Java SDK, `streamHandlerExecutor` is the client-wide setting for the executor that runs async stream handlers, and each async stream holds one of its threads until the stream ends. `completionExecutor` sets the executor that starts async requests and processes their responses. When both share one bounded executor, a few streams can take every thread and delay all other async calls.

Don't pass the same bounded executor to both methods. This builder gives stream handlers their own pool:

```java
AnthropicClient client = AnthropicOkHttpClient.builder()
    .fromEnv()
    .streamHandlerExecutor(Executors.newFixedThreadPool(4))
    .build();
```